John Strenio, a Data Scientist on Scribd's Applied Research team, led the scoping and experimentation that opened Scribd, Inc.'s project to generate document metadata with AI. "We started by testing language capabilities and summarization abilities across various models," he recalled in Anthropic's case study. He also named an obstacle: "One of the difficulties in that experimentation phase was evaluating the quality of the models and the prompts we were using." The company ultimately chose Claude.